**Is any Claude Tag setting safe to omit from Terraform?**

> Ten years of Terraform taught me that unset attributes get ignored. Same for Claude's Slack settings, right?

Wrong here, with one exception. A Claude Tag resource in Anthropic's Terraform provider is the full declaration for a single Slack channel or workspace. When a setting is missing from it, Terraform clears the stored value and an inherited one takes over. In a channel, for example, that can be the workspace's value.

A channel's reply mode is the only exception: omit it and Terraform does not clear it. Claude Tag covers Claude's settings in Slack, and these resources use the Claude Tag API, a beta limited to Claude Enterprise organizations.